Code that decides whether an Anthropic program applies to an end customer has two shapes of value to handle on a retrieved Claude Platform user profile. It may find an object, in which case only a `status` of `active` means the program applies, while `pending` and `rejected` mean it doesn't. It may also find `null`, which signals that Anthropic has nothing to report for that program. Finding `null` everywhere is expected for an organization where programs haven't been enabled. These values live under the per-program keys of `programs`.